**Serving end customers with agent sessions: an attribution gap**

Per-customer attribution on Claude Platform covers Messages, token counting and Message Batches requests that carry a `uprof_` ID, but one product ignores that ID. A company that builds its customer-facing service on this product's sessions ends up with usage linked to no end customer, whether or not the header is sent. The next step for such a company is contacting its Anthropic account team. The product is Claude Managed Agents.